# Worked example: following one compaction through a tool runner

This trace uses the Anthropic TypeScript SDK's tool runner, created by `anthropic.beta.messages.toolRunner()` with `betas: ['compact-2026-09-04']` and a search tool. Compaction replaces the history with a summary.

```ts
for await (const message of runner) {
  if (message.stop_reason === 'compaction') {
    console.log(message.content[0], message.usage.iterations);
  }
  if (message.usage.input_tokens > 100_000) {
    runner.compactBeforeNextTurn();
  }
}

console.log(await runner);
```

**Message A crosses the threshold and contains a tool call.** The loop calls `compactBeforeNextTurn()`, which only books the compaction. The search still runs, because the turn must finish, tool calls and all. Had message A stopped with `pause_turn`, the runner would have resumed and completed that turn first.

**The runner requests a summary, and message B arrives.** B is the compaction response, yielded like any other message. The first logged value is its first content block, whose `content` is the summary. B reports 0 for top-level `usage.input_tokens` and `usage.output_tokens`, so the code logs `usage.iterations` to see the cost. B uses up none of `max_iterations`.

**Inside the loop body for B, some calls behave differently.** `compactBeforeNextTurn()` is a no-op here. `pushMessages()` throws, and so does `setMessagesParams()` if it replaces `messages`, because B is about to become the history. Other params remain changeable.

**The run carries on** with B in place of the earlier messages.

**Variation 1: A is the last turn.** The runner compacts and then stops. Provided a summary comes back, B is the last message received, so `await runner` and `runner.done()` resolve to B rather than A.

**Variation 2: the call precedes the loop.** The compaction then goes out as the first request, unless a paused turn needs finishing.